**Tool-result-only user messages keep the cache valid**

A user message containing only tool results leaves the prompt cache valid when thinking is used on the Claude API. Tool results are the outputs an application returns after Claude requests a tool call. As an example, Claude responds to a weather question with a thinking block and a `tool_use` block, and the application replies with just the `tool_result`. That reply does not invalidate the cache. User content other than tool results has model-specific effects.